An executive assistant has been told to find hands-on AI training for her CEO, who wants to learn from other senior leaders rather than sit through a vendor demo. Quantium, an AI and data analytics company headquartered in Australia, runs such a program, called AI Executive Edge. Justin Spratt, Quantium's Executive, AI Partnerships, described it to Anthropic in a Q&A as a C-suite GenAI (generative AI) training masterclass that is peer-to-peer. Quantium's leadership team runs the sessions in person for other CEOs and executives, delivering three hours of practical training directly to C-suite participants. Spratt's reasoning was that successful organization-wide AI adoption is led from the top. Quantium had also extended AI Executive Edge to its clients, training their leadership teams to use generative AI in their own roles.